`retrieve_level_two(query, db)` is the Python retrieval function for Level 2 of the Claude Cookbook retrieval augmented generation (RAG) guide published July 2, 2024. It asks the vector database `db` for up to three matches, formats the heading, text and summary of each inside `<document>` tags, and returns two values: the raw results and the concatenated context string.

```python
def retrieve_level_two(query, db):
    results = db.search(query, k=3)
    context = ""
    for result in results:
        chunk = result["metadata"]
        context += f"\n <document> \n {chunk['chunk_heading']}\n\nText\n {chunk['text']} \n\nSummary: \n {chunk['summary']} \n </document> \n"
    return results, context
```